`retires_at` is an RFC 3339 datetime string on each item of the Anthropic Terraform provider's `anthropic_models` data source. It holds the model's currently scheduled retirement date, and that schedule can be revised until retirement occurs. The value is `null` while the model is `active` or while no retirement is scheduled. When a `deprecated` model shows a date in the past, its retirement is overdue; the date does not show that retirement has happened. The lifecycle stage is the retirement signal.